A parent organization with a linked Claude organization for engineering and another for sales needs two credentials to tag claude.ai projects in both, since each linked organization requires its own Admin API key. Those keys are used for requests to the project tag endpoints on Claude Platform. The feature's status is beta, and its beta header is `ce-project-tags-2026-10-09`.